**A colleague sent me a `tools` array for an MCP-connected agent in Claude Managed Agents, and I can't follow the first entry. What does it set?**

Under the `managed-agents-2026-04-01` beta, an agent such as `"MCP Agent"` on `claude-opus-5-6` can list two toolsets side by side:

```json
"tools": [
  {
    "type": "agent_toolset_20260401",
    "default_config": { "permission_policy": { "type": "auto" } },
    "configs": [
      { "name": "web_fetch", "enabled": false },
      { "name": "web_search", "enabled": false }
    ]
  },
  { "type": "mcp_toolset", "mcp_server_name": "my-tools" }
]
```

The `agent_toolset_20260401` entry sets the `auto` permission policy as its default and uses `configs` to switch off `web_fetch` and `web_search`. Turn those on only when the job needs the web. Under `auto`, a call can pause for your approval: answer `deny` when nobody is watching the run, and never answer `allow` to every paused call. The second entry points to the MCP server named `my-tools`.